**User objects and connector objects compared: the organization Analytics API**

The Claude platform's organization Analytics API reports daily activity from more than one angle. Some of its objects describe a single user on a given day, and others describe a single connector on a given day. The table lines up several of them by product.

| Product | Single user, one day | Single connector, one day |
|---|---|---|
| Claude.ai | `AnalyticsChatMetrics` | `AnalyticsConnectorChatMetrics` |
| Claude Code | `AnalyticsClaudeCodeMetrics` | `AnalyticsConnectorClaudeCodeMetrics` |
| Cowork | `AnalyticsCoworkMetrics` | `AnalyticsConnectorCoworkMetrics` |

In the Claude.ai row, both names contain "Chat", and both objects carry Claude.ai activity metrics.

Three further objects belong on the user side. `AnalyticsCoreCodeMetrics` carries core Claude Code activity metrics for one user on a given day. `AnalyticsDesignMetrics` does the same job for Claude Design. `AnalyticsClaudeTagMetrics` covers Claude Tag, and its subject is defined more narrowly as a single linked user on a given day.

On the connector side, Office Agent activity comes at two levels of detail. `AnalyticsConnectorOfficeMetrics` gives one connector's Office Agent activity metrics for a day, broken out by Office product. `AnalyticsConnectorOfficeProductMetrics` gives one connector's Office Agent activity metrics for a day within one Office product.